Two routes put a package of skills in front of Claude in Slack. One places it inside a bundle, the named set of access and instructions for one kind of work, which is then applied where it's needed. The other skips the bundle and attaches the package straight to a single channel, a whole workspace, or all of Slack. In Claude Tag the package is called a plugin, and either route is open to an Owner or to a Claude Tag admin, a role whose **Claude Tag Admin** permission is available on the Enterprise plan.